ad-group-architecture is a skill in the Claude plugin OpenAI Ads Optimizer by Automations.app, which covers OpenAI ChatGPT Ads. Its task is to create a clean hierarchy. According to its description, that hierarchy has three qualities: the themes are meaningful, the destinations are distinct, and the names are friendly to analysis. The plugin is educational and independent of OpenAI.